**`SKILL.md` and custom skills in Claude Code**

A `SKILL.md` file defines a skill, which is a reusable workflow in Claude Code. Save it in a folder under `.claude/skills/`, named for the skill:

```
.claude/skills/<name>/SKILL.md
```

Doing so creates a `/name` skill that the entire team can use. Skills are plain Markdown, so a colleague who receives the file can adopt it immediately. One example is a `/ship` skill that runs tests and lint before committing.